# Decision guide: query the Anthropic SDK span or the Claude API span?

OpenTelemetry spans for a Claude request can come from the Anthropic SDK in the application, from the Claude API, or from both. API spans have the `service.name` `claude-platform`, and SDK spans use the application's own. The right one to query depends on the question.

**How many tokens did a counting request return, and for which model?** Use the SDK span. Both sides emit `anthropic.messages.count_tokens` for `POST /v1/messages/count_tokens`, with the same kind and parent as `anthropic.messages.create`. However, `gen_ai.request.model` and `anthropic.message.count_tokens.input_tokens` are only on the SDK span. The API span is its child and has no children of its own. Leave that count out of token usage totals, because it isn't usage.

**What happened in a call to the OpenAI-compatible endpoint?** Use the API span `anthropic.chat.completions.create`, emitted for each authenticated `POST /v1/chat/completions` request. It resembles the API's `anthropic.messages.create` span apart from its source, children and some attributes, and it has an `anthropic.model_request` child per model request.

**Which agent and environment does a Managed Agents session use?** Read `anthropic.sessions.create`. It has `gen_ai.agent.id`, `gen_ai.agent.name`, `anthropic.session.environment.id` and `gen_ai.request.model`, which is the model of the agent that runs the primary thread. When the request failed, the SDK span omits the agent's name and the model.

**Where is the session's first turn?** Go one level below the SDK's `anthropic.sessions.create` span to its child, the API span. If the request had non-empty `initial_events`, the `anthropic.session.turn` span for the agent's first turn, and any retry of it, is a child of that API span, alongside MCP client spans.